Customer approval under Enterprise Frontier Safeguards (EFS) for customer traffic (beta) has two owners. The platform, which is the company serving Claude, checks the customer's eligibility on its own systems and marks the customer's user profile (the API record that identifies their requests) as eligible. Anthropic then approves or declines. The process runs only where customers must be eligible. It doesn't apply when Anthropic has told the platform that its customers apply directly, because the platform then neither checks nor marks them.